A developer at a solar installer built an internal tool that labels Claude projects by territory. To save time, it remembers in a config file whether a label accepts free text, and it lowercases and trims identifiers before using them. Both shortcuts break rules for project tags in the Claude Admin API (beta, header `ce-project-tags-2026-10-09`).

The first concerns `allow_any_value`. An organization owner can switch a tag key, the label's name, between **Predefined values only** and **Any value** at any time, so a saved copy can be out of date. Code shouldn't store `allow_any_value` between runs. The tool should get it anew each run.

The second concerns project IDs. A project ID is to be treated as an opaque string and sent unchanged, as in `/projects/{claude_project_id}/tags`. The developer removes the lowercasing and trimming step and passes each ID along exactly as received.